**The form posts to the app, so why list a Claude host?**

The form around a Claude submit button points at the app's own route, so an outside host can look irrelevant to the policy. That route, however, answers by redirecting the user to Claude. For this reason, an app using Claude Platform OAuth (in beta) for sign-in or Linked billing checks its Content Security Policy for a `form-action` directive. If the directive is present, the value to add is `https://auth.claude.com`.